**Q: Helm, Claude Platform MCP tunnel, full decommission. Commands in order, please.**

There are three steps, and the middle one happens in the Claude Console. They apply to MCP tunnels on Claude Platform, which are in research preview.

First, stop the tunnel stack:

```bash
helm uninstall mcp-tunnel -n mcp-tunnel
```

Second, open the **MCP tunnels** list in the Console and archive the tunnel.

Third, delete the Kubernetes Secrets that store the credentials:

```bash
kubectl -n mcp-tunnel delete secret \
  mcp-tunnel mcp-tunnel-token mcp-tunnel-cert \
  --ignore-not-found
```

The command names every Secret that either setup flow can leave behind. The `mcp-tunnel` Secret comes from setup with programmatic access, and the other two are the ones you create yourself without it.